One computer may hold projects from two accounts or organizations, and both sets can often be brought into Claude. Confirm permission before crossing that boundary, since the uploaded copy takes on the settings of its destination. The attempt can be blocked too: certain organizations' work can't go into a different one, and Team or Enterprise work may not be addable if you've left that organization or sign in to it with another login. These rules govern adding standalone Claude Science app work at claude.ai/move-claude-science.